**My tool takes a 20-digit ID, and the MCP Inspector CLI refuses it when I pass it with `--tool-arg`. Is this a bug? How do I get it through?**

It's deliberate. Wherever the MCP Inspector CLI JSON-parses a `--tool-arg` value, it refuses an integer beyond ±2^53 instead of silently rounding it to a different number.

You have two ways to send the ID as a string. One is to declare the property as a string in the tool's input schema, so the text is sent as typed. The other is to put quotes around the value itself:

```bash
mcp-inspector --cli <server> --method tools/call --tool-name mytool \
  --tool-arg id='"12345678901234567890"'
```

Replace `<server>` with your server command, URL or config selection.